**Q: .NET developer here. I've seen Python's decorator for defining Claude tools. What's the equivalent in Anthropic's C# SDK when I want tools run for me automatically?**

In C#, you define each tool as a `BetaRunnableTool` and use it with the tool runner, the beta SDK helper that handles the tool-use loop. Two members carry the substance. `Definition` describes the tool and contains a JSON schema for its input. `Run` is a delegate holding your logic, and it runs when Claude calls the tool. Python's `@beta_tool` decorator derives the schema from the function's arguments and docstring, whereas in C# you provide the schema in `Definition`.